**Q: A colleague told me a skill's bundled files are listed as "unlimited" in size because scripts can run without being read. Is that really the reasoning?**

Yes, that is the reason given. The skill-creator guide in Anthropic's plugin-dev plugin describes progressive disclosure, a three-level system for loading a skill into context. The first level, the name and description, is about 100 words, and the second, the `SKILL.md` body, is under 5k words. The third level, bundled resources, is marked "Unlimited*".

A footnote explains the asterisk: "Unlimited because scripts can be executed without reading into context window." The guide also notes that Claude may still need to read a script for patching or environment-specific adjustments.